**Choosing a skill in the B12 plugin: a decision guide**

Someone who adds the B12 plugin from the Claude marketplace on claude.com gets a pair of skills: `website-generator`, displayed as Website Generator, and `b12-website-editor`, displayed as B12 Website Editor. The state of the website decides which one fits.

**If no website exists yet, use `website-generator`.** This skill uses AI to produce a new B12 website. Its input is a brief description of the project or business, covering things such as its goals, and the user must provide it. Consider the owner of a bakery who has no site. She would write a few sentences about the bakery and what she wants the site to accomplish, and the skill would create the website from them. The plugin's listing says that the site is created in seconds and calls it professional, engaging, and user-friendly.

**If a B12 website is already live, use `b12-website-editor`.** This skill is for editing and improving that site, and it does so with Claude's browser access in Claude Cowork. Suppose the same bakery owner later wants the design of her live site changed. Claude can operate the B12 editor directly to apply the change: it takes screenshots, scrolls, clicks, and types into the editor itself.

**Two questions settle most cases:**

1. Is the goal a new B12 site? Prepare a short description of the business or project, because Website Generator needs one.
2. Is the goal a design change to a live B12 site? Work in Claude Cowork, where B12 Website Editor uses Claude's browser access.